**Bedrock-style gateway for Claude Code: do I forward the `anthropic-beta` header like on the Messages API?**

I assumed the version and beta values were always HTTP headers. Is it the same when my gateway exposes Amazon Bedrock's API?

No. In the Amazon Bedrock InvokeModel format those values travel in the request body, as the fields `anthropic_beta` and `anthropic_version` (with underscores), and your gateway has to forward both fields untouched.

Claude Code picks this format when `ANTHROPIC_BEDROCK_BASE_URL` is set together with `CLAUDE_CODE_USE_BEDROCK=1`. It then uses these endpoints, the last of which is optional:

```
/model/{model}/invoke
/model/{model}/invoke-with-response-stream
/model/{model}/count-tokens
```